Logfire is a plugin listed in the Claude marketplace. Its maker is Pydantic, and its job, as the listing describes it, is to add Logfire observability to Python applications. The plugin shares its name with the observability it brings in. The listing sits at claude.com/marketplace/plugins/logfire, where Pydantic is credited under "Made by".